Having Claude pull in a webpage or PDF from a Microsoft Foundry deployment goes through the Messages API, since no other API appears in Foundry's availability listing for this capability. It is available for all models whether Azure or Anthropic hosts the deployment, although Azure hosting restricts the tool to its basic version, `web_fetch_20250910`. To use it, add the web fetch tool, named `web_fetch`, to the `tools` list of the Messages API request.